Suppose you created an agent on a self-hosted Claude Managed Agents server and know its name, `Quickstart agent`, but need its ID to start a session. The expression `data.#(name=="Quickstart agent").id` picks the matching entry from the agent list and extracts its `id`. Supply it to `--transform`, alongside `--format raw` and `--raw-output`, on the `ant` CLI command `ant beta:agents list`:

```bash
AGENT_ID=$(ant beta:agents list --format raw \
  --transform 'data.#(name=="Quickstart agent").id' --raw-output)
```